**What to write down before the window closes**

Claude's end-of-session notes for a dog-walking app's backend say only "made progress." The next session, starting in a fresh context window, cannot tell what is finished or where to begin.

Freeform notes in a file such as `progress.txt` work well for general progress, and Anthropic's example shows a useful shape:

```text
Session 3 progress:
- Fixed authentication token validation
- Updated user model to handle edge cases
- Next: investigate user_management test failures (test #2)
- Note: Do not remove tests as this could lead to missing functionality
```

The first line labels the session, and finished work follows. The "Next:" line names the failing `user_management` test, which is test #2 in the companion `tests.json` file that tracks test status. The "Note:" line warns against removing tests. The developer can paste this example into the prompt and ask Claude to leave notes of the same form.